**Q: Our AWS role already works with Claude Tag in the analytics Slack channel. Now the finance channel needs it too. I figured I'd just connect the role again, but I got "This role is already connected in the bundle". How do I get it into the second channel?**

Leave the connection as it is and extend the bundle. In Claude Tag, an AWS role can be connected in one access bundle only, and Claude uses the role wherever that bundle applies, within the limits for channels with guests and Slack Connect channels. Apply the existing bundle that holds the role to the finance channel as well. New threads there pick up the connection on their own. In a thread that's already running, ask Claude to use AWS, and send `@Claude !restart` in that thread if Claude still can't.